**`tool_choice`, thinking and `output_config.effort` under prompt caching**

`tool_choice`, the thinking configuration and `output_config.effort` are Claude API request settings that can turn every request into a prompt cache miss when they vary between requests. For `tool_choice` there are two options: keep it stable, or place the `cache_control` breakpoint, the marker used for prompt caching, before the point of variation. The thinking configuration and the effort level should be held constant for the life of a cached conversation.